Suppose a Model Context Protocol (MCP) 2026-07-28 client receives a result whose required string field `resultType` reads `"input_required"`, as in the schema's examples. Such a result can carry an `InputRequests` map in `inputRequests`, a string in `requestState` and a `ResultMetaObject` in `_meta`; one or both of the first two MUST be there. An index signature also lets the object hold arbitrary extra keys:

```ts
[key: string]: unknown;
```

The interface that defines these fields is `InputRequiredResult`, the server's signal that the request needs additional input.